**Q: For a Q&A section on a business site, am I right that the seo-ai-visibility skill wants the quick answer up top and FAQ markup added afterward?**

Yes. For question pages, the content rewrite guide of the seo-ai-visibility skill in Anthropic's small-business plugin says to give the short answer first, then the detail, and then mark the section up as `FAQPage` schema. Its reason for the markup is that the content genuinely is a FAQ. One of its sample entries shows the order:

```
## How fast can you get here in an emergency?

Usually within 2 hours during business hours, same day outside them. If
we can't make it in that window we'll say so on the phone rather than
leave you waiting.
```

The response time comes in the first sentence, and the caveat follows it.